`claude remote-control` server mode has three cases in which Claude Code does not support MCP skills, the skills an MCP server provides alongside its tools. They are unsupported on Team and Enterprise plans. They are unsupported on Claude Code versions before v2.1.349. They are also unsupported in sessions that you didn't start at claude.ai/code or in the Desktop or mobile app. Matching any one case is enough to rule them out.